`patches.jsonl` is the machine-readable product of a fix job in the Claude Security plugin for Claude Code. It holds one record per unit, a unit being one selected finding. Each record has these fields:

```
id, status, base, patch, note, claims, untested, tests_run,
reviewed_paths, attack_paths, attempts, confirmed, diffstat,
apply_check, decline_reason
```

The `base` field is the revision that every patch applies to.